**A checklist for a null token**

A museum's audio-guide generator on claude-fable-5-1 crashes when its retry code finds `null` where it expected a credit to pass to another model. The refusals look alike, yet only some carry a value.

Fallback credit on Claude Platform (beta, header `fallback-credit-2026-07-01`) fills `stop_details.fallback_credit_token` only when every one of these holds:

- The model supports fallback credit.
- The request read tokens from the cache or produced output that another model can continue.
- The refusal meets any extra conditions for its category.
- The request isn't part of a batch.
- The refusal doesn't come after a tool call that didn't match the developer's schema.
- The request doesn't turn on `resumption`. With `resumption`, the app resumes on another model instead.

If any condition fails, both the token and `fallback_has_prefill_claim` are `null`, so the retry code needs a branch for that case.